A craft brewery's inventory assistant has a helper with a long, careful prompt about forecasting malt and hop orders. The lead agent rarely calls it, and when it does, it forgets to pass the sales file. The helper's description says only "Helper 2".

In a Claude Managed Agents multiagent session (beta), the coordinator chooses whom to spawn from each roster entry's `name` and `description`. Those two fields should be written for the coordinator to read: what the agent is good at, and what to hand it. With the Python SDK:

```python
forecaster = client.beta.agents.create(
    name="Ingredient forecaster",
    description="Forecasts malt and hop orders. Give it the sales CSV path and the brewing schedule path; it reports quantities per week.",
    model="claude-sonnet-5-6",
    system="Forecast ingredient needs from the files you are given and report weekly quantities.",
)
```

The name must be unique across the roster, and it should not be `self`.